**Omitting `workflows` does not turn them off**

Someone keeping a Claude Managed Agents (beta) agent cheap might leave workflows out of its configuration and assume no workflow runs can start. On the `multiagent_20261001` type the opposite holds: saying nothing leaves dynamic workflows enabled, and each agent in a run consumes tokens. Opting out takes an explicit entry in the agent's `multiagent` block, namely `workflows: {"type": "disabled"}`.